A million base input tokens on Claude Haiku 4.5 are rated at $1 under Anthropic's standard model pricing, and the same rate applies on Claude in Microsoft Foundry and Claude Platform on AWS. With a hypothetical 10 percent negotiated discount, the amount drops to $0.90 before any unit conversion happens. Dividing by $0.01 USD yields 90 units where an undiscounted account would be metered 100. These are Claude Consumption Units (CCUs), and a discount always appears as fewer of them, never as a cheaper one.